The default ITPM (input tokens per minute) rate limit of the Claude API treats the three input token fields differently:

- `input_tokens`, the tokens after the last cache breakpoint: counted
- `cache_creation_input_tokens`, the tokens being written to the prompt cache: counted
- `cache_read_input_tokens`, the tokens read from the prompt cache: not counted

Because only uncached input is charged against ITPM, the limits are effectively higher than the published numbers first suggest.